Marcus, a freelance data journalist, is about to let a cloud coding session work on the Mac where he keeps his projects. He is tired of clicking approve over and over, but he also wonders whether fewer interruptions means nothing can go wrong.

Auto mode governs this. In auto mode, Claude Code cloud sessions run commands on the user's computer without asking each time, so Marcus would not be prompted before every command. Anthropic attaches a warning in its Claude changelog entry of November 30, 2026: "Auto mode reduces permission prompts but doesn't guarantee safety." The answer to his second question is therefore no, since fewer prompts carry no promise that the commands are safe. The desktop app setting involved is "Let cloud sessions run commands here in auto mode", and it asks him to confirm when he turns it on.